Keeping a prompt cached for an hour on the Claude API means paying double the input rate for the tokens written, while the 5-minute duration charges 1.25 times that rate. Tokens later served from the cache are priced below base input, at a fraction set per model. Anyone computing cost per task therefore prices these two counts, cache writes and cache reads, apart from regular input, confirming the multipliers on the pricing page instead of recalling them.